Registering a newly named bucket and applying a fresh setup file from a new empty folder should wait for one earlier step when the reason is an encryption key problem. This concerns Google Cloud Storage customer-owned storage under Enterprise Frontier Safeguards (beta on Claude Platform), in two situations: the default key from activation can't be restored, or a different key is wanted. In either one, begin by contacting your Anthropic account team.